Priya manages product at a language-learning startup, and every Friday she exports spreadsheets from two analytics tools, flips between tabs and retypes numbers into a team update. The routine takes an hour, and she sometimes copies a figure into the wrong row.

Claude in Chrome, the browser extension available to all paid plan users, fits this chore. It navigates web analytics dashboards such as Amplitude, Mixpanel or other tools, reads the same reports Priya would read, and extracts the metrics she specifies. It then compiles them into a summary she can paste into a team update or Slack, with no exports, tab-switching or manual copying.

Priya installs the extension, logs into her analytics tools in Chrome, and tells Claude which metrics she needs and which tool holds each one. Claude handles the navigation and extraction.